# Self-test: find the four faults in a compaction check

The Python snippet below should confirm that thinking in a kept turn (one left after the compaction block) survives Claude API compaction, a beta feature. `history` holds two turns produced on Claude Fable 5.1, `second` is the response for the later one, `BETAS` lists `compact-2026-09-04` and `thinking-binding-controls-2026-08-01`, and `THINKING` is adaptive with `prefix_mismatch_behavior` at `"error"`. `OTHER_MODEL` is a model that doesn't run the prefix check, the validation of returned thinking against its conversation.

```python
summary = client.beta.messages.create(
    model=OTHER_MODEL, max_tokens=16000, system=SYSTEM, betas=BETAS,
    thinking=THINKING, messages=history, compaction={"type": "summarize"},
)
history = [*history[2:], {"role": "assistant", "content": summary.content}]
```

**Answers**

1. **Model.** Every step needs a model that runs the check, because one unable to read a thinking block discards it with no error. Use `claude-fable-5-1` throughout; Claude Fable 5.1 was the first model to check sent-back thinking.
2. **Slice.** Sending all of `history` summarizes the turn meant to be kept. `history[:2]` covers only the oldest turn.
3. **Order.** The block goes first, the kept turn second and a new `user` message last.
4. **Missing guards.** Nothing confirms that a summary exists or that the kept turn contains thinking.

```python
count = sum(block.type == "thinking" for block in second.content)

summary = client.beta.messages.create(
    model="claude-fable-5-1", max_tokens=16000, system=SYSTEM, betas=BETAS,
    thinking=THINKING, messages=history[:2], compaction={"type": "summarize"},
)
if summary.stop_reason != "compaction":
    raise SystemExit(f"No summary: {summary.stop_reason}")

history = [
    {"role": "assistant", "content": summary.content},
    *history[2:],
    {"role": "user", "content": "Which day should the release go out?"},
]
```

`count` must be at least 1. Send the rebuilt `history` and measure `input_transformations` on the reply. A passing run shows 1 thinking block kept and 0 dropped.